The redirect URI registered at an organization's identity provider decides which loopback host Claude Desktop on 3P should use for Vertex Workforce Identity sign-in. A registration that names `localhost` is the only reason to select `localhost`; the other permitted value is `127.0.0.1`. This choice is the `redirectHost` enum, one of the attributes of the `inferenceVertexWorkforceOidc` object.